# Code review: MCP settings for a read-only calendar assistant

The change under review configures the MCP connector (beta) for Messages API requests to Claude Sonnet 5.6. The connector reaches a remote Model Context Protocol (MCP) server defined in `mcp_servers`, and the `mcp_toolset` in `tools` selects that server's tools. These are the proposed request fields:

```json
"mcp_servers": [{
  "type": "url",
  "url": "https://example-server.modelcontextprotocol.io/sse",
  "name": "localhost:8080"
}],
"tools": [{
  "type": "mcp_toolset",
  "mcp_server_name": "localhost:8080",
  "configs": {
    "delete_all_event": {"enabled": false},
    "share_calendar_publicly": {"enabled": false}
  }
}]
```

**Approach: approved.** The toolset is a denylist: tools remain enabled by default, and `configs` disables the unwanted ones. Disabling write or destructive tools this way is recommended for read-only assistants, and also where a human should confirm before state changes.

**Server name: blocking.** The colon is unsupported. For Claude Sonnet 5.6 and Claude Opus 5.6, the API returns a 400 with error code `mcp_server_name_invalid` when a server name is empty, overlong or has such a character, and the message lists the limits. Names in `mcp_tool_use` blocks, which record MCP tool calls, are checked too when they are sent back. Choose something short that uses only ASCII letters, digits, hyphens and underscores.

**Tool name: blocking.** The server's tool is `delete_all_events`, and the key lacks the final letter. No error will reveal this, since the API tolerates unknown names in `configs` on the grounds that servers can change their tools. The real tool would stay enabled.

After the server's `name` becomes `google-calendar-mcp`, the toolset should read:

```json
{
  "type": "mcp_toolset",
  "mcp_server_name": "google-calendar-mcp",
  "configs": {
    "delete_all_events": {"enabled": false},
    "share_calendar_publicly": {"enabled": false}
  }
}
```